"Forbidden" greets a junior engineer at a ski-resort trip planner whenever she tries to open a flagged guest message, and she wants a list to work through. Her team uses Claude Platform.

A 403 on a message read, the Safety Cases API request that reads a flagged message, calls for these checks on Claude Platform:

1. The request sends an access token for flagged messages.
2. That token has the `flagged_messages:read` scope.
3. The user or service account behind the token has the admin role.
4. `ANTHROPIC_API_KEY` and `ANTHROPIC_AUTH_TOKEN` are unset if they hold other credentials.
5. If the organization has an IP allowlist, the request comes from an address on it.

Scope and role are separate requirements. A token with the right scope still needs its user or service account to be an admin.